During a tidy-up of a shared team wiki, Kenji finds the token for an old MCP tunnel pasted into a setup note. The tunnel is no longer needed, and he wants to be sure that the pasted value stops being usable.

Archiving the tunnel through the Claude Tunnels API covers this. A request to `POST /v1/tunnels/{tunnel_id}/archive` invalidates the tunnel token as part of the archival. The request must include `anthropic-beta: mcp-tunnels-2026-06-22`, since the Tunnels API is a research preview that may change without a deprecation period.

The step suits Kenji's case only because the tunnel is finished. Archival cannot be reversed, and it does more than invalidate the token: all non-archived certificates on the tunnel are archived too, and the hostname is retired and never re-allocated.